Mei has been matching blocked Claude requests to her scanning vendor's records by eyeballing timestamps, which fails whenever several blocks land in the same minute. Two identifiers in the Compliance API feed replace that guesswork. Her organization uses Inference hooks, where an endpoint inspects requests, and each denial appears at `GET /v1/compliance/activities` as an `inference_hooks_request_denied` activity.

`request_id` is Anthropic's identifier for the denied request. It is the same value that was sent to the Inference hooks endpoint as `request_id`, so it lines up with whatever the endpoint logged on receipt. `reference_id` is the endpoint's own identifier for the scan, which lets Mei find the corresponding record in the inspection provider's console. It is set only when the endpoint returned one. Both fields are optional and can be null, so her join handles missing values.